**Two checks for the customer, in two places**

A customer about to link should confirm one account on your screen and another on the approval page. Next to your link button, show which account in your product is being linked. In your instructions, ask the customer to look at the Claude account that the approval page displays. Both messages should be in place before real customers use Linked billing, the Claude Platform OAuth beta feature that bills Claude API requests to a customer's Claude organization.